**Finding which search result Claude cited**

To match a citation to one of the `search_result` content blocks in a Claude Messages API request, number those blocks from 0 in order of appearance, continuing across every message and tool result. Leave server-side web search results out of the numbering, and keep it apart from `document_index`, which is counted on its own. The position you arrive at corresponds to the `search_result_index` field of a `search_result_location` citation.